**If the timing offset on scheduled Claude agent runs is a percentage, a weekly job could drift by a whole day. That can't be right?**

It can't drift that far, because the percentage has a cap. Claude Managed Agents scheduled deployments (beta) apply jitter, a small variation in the actual start time, to distribute load. The jitter is up to 15 percent of the interval between runs, with a floor of 5 seconds and a ceiling of 9 minutes.

For a weekly schedule, 15 percent would be roughly a day, so the 9-minute ceiling governs instead. An hourly schedule lands exactly on that ceiling, while a run every ten minutes gets up to 90 seconds. Don't count on any run starting at precisely the configured time.